A choice between Azure infrastructure and Anthropic infrastructure exists for only part of the Claude lineup on Microsoft Foundry. Three Opus models have both options: Claude Opus 5.5 (`claude-opus-5-5`), Opus 5 (`claude-opus-5`) and Opus 4.8 (`claude-opus-4-8`). So do three Sonnet models: Claude Sonnet 5.6 (`claude-sonnet-5-6`), Sonnet 5.5 (`claude-sonnet-5-5`) and Sonnet 5 (`claude-sonnet-5`). Two Haiku models complete the list: Claude Haiku 5.5 (`claude-haiku-5-5`) and Haiku 4.5 (`claude-haiku-4-5`). These eight can be deployed as Hosted on Azure or Hosted on Anthropic.